Three fields, grape, region and style, are all that a wine-cellar app extracts from a label description. Yet in a trial of Claude through OpenAI client code, a request still reports `finish_reason: "length"` after the developer raised the token limit.

The request uses `response_format` with a JSON schema in the Claude API's OpenAI SDK compatibility layer. There, `"length"` signals that the JSON can be cut short or absent, but on models later than Claude 5.5 it has a second possible meaning: the response doesn't match the schema.

The first `"length"` result is discarded and retried with a higher `max_tokens` or `max_completion_tokens`. When the retry ends identically, resending should stop. The developer then checks that prompt and schema ask for the same keys and values, for instance whether the prompt names a "vintage" key that the schema lacks.